Reusing a container is necessary but not sufficient for a Python variable to carry over between Claude API requests that use the code execution tool. Programmatic tool calling, in which sandboxed code calls the request's other tools, is also required. The model matters too: on Claude Haiku 4.5 the feature isn't available, and newer tool versions act like `code_execution_20250825`. The remaining requirement for keeping interpreter state such as variable bindings is the tool version, which must be `code_execution_20260120` or later.